A brewery's production planner started from Anthropic's example Python event loop for Claude Managed Agents with async tools (sessions created with `async_tools={"type": "enabled"}`). Now the developer wants it to attach to sessions made by another service, take overlapping questions, and let helper agents order hops and malt.

That example has stated limits. It's meant for one turn at a time, and only on a session that the same process created. Code that handles a session it didn't create should check the session's `async_tools` field.

Helper agents, called subagents, add a further gap. They run in their own threads, and their waiting calls reach the session stream. After a reconnect, the example loop can start a call whose subagent thread has already terminated. To drop such calls, the client also tracks `session.thread_status_terminated` events.